**Q: Could someone show the Python code that actually asks Claude a question and lets it use my custom tool? I have the Agent SDK tool and server defined already.**

Import `query`, `ClaudeAgentOptions` and `ResultMessage` from `claude_agent_sdk`. This assumes `weather_server` came from `create_sdk_mcp_server` and holds a `get_temperature` tool. The `mcp_servers` option registers it under the key `weather`, and `allowed_tools` pre-approves the tool by its fully qualified name. The loop prints `message.result` for a `ResultMessage` whose `subtype` is `"success"`.

```python
import asyncio
from claude_agent_sdk import query, ClaudeAgentOptions, ResultMessage


async def main():
    options = ClaudeAgentOptions(
        mcp_servers={"weather": weather_server},
        allowed_tools=["mcp__weather__get_temperature"],
    )

    async for message in query(
        prompt="What's the temperature in San Francisco?",
        options=options,
    ):
        if isinstance(message, ResultMessage) and message.subtype == "success":
            print(message.result)


asyncio.run(main())
```